**PDF input compared with image input in the Claude API**

PDF input in the Claude API works much like image input, and the code for the two is nearly identical. What differs functionally is the file type specification: the content block's `type` and the `media_type` inside its `source`. A PDF block in Python looks like this, with `file_bytes` holding the base64-encoded file:

```python
{
    "type": "document",  # "image" for an image
    "source": {
        "type": "base64",
        "media_type": "application/pdf",  # "image/png" for a PNG image
        "data": file_bytes,
    },
}
```